With AWS credentials, checking whether the Compliance API is enabled for an organization means sending a SigV4-signed request to a host that includes the AWS region. In curl, `--aws-sigv4` performs the signing with the value `aws:amz:$AWS_REGION:aws-external-anthropic`:

```bash
curl https://aws-external-anthropic.$AWS_REGION.api.aws/v1/organizations/compliance_settings \
    -H 'anthropic-version: 2026-10-21' \
    --aws-sigv4 "aws:amz:$AWS_REGION:aws-external-anthropic" \
    --user "$AWS_ACCESS_KEY_ID:$AWS_SECRET_ACCESS_KEY" \
    -H "x-amz-security-token: $AWS_SESSION_TOKEN" \
    -H "anthropic-workspace-id: $ANTHROPIC_AWS_WORKSPACE_ID"
```

That command is the Claude Platform on AWS form of the Get Compliance Settings endpoint.